A game studio runs its build farm on an internal network, and a Model Context Protocol (MCP) server there reports build status and failure logs. One tools programmer wants a Claude agent to read those logs and summarize why last night's build broke. Giving the server a public URL is off the table, since the build farm has no internet-facing hosts.

This is one of the conditions MCP tunnels are meant for: Claude needs to use an MCP server that can't have a public endpoint. The tunnel supplies a path to the server while it stays private, and the tunnel's connections start inside the studio's network.

Since the programmer is building the agent with Claude Managed Agents, the matching product is Claude Platform. MCP tunnels are in research preview there, so the programmer requests access to the preview and then sets up a tunnel.